**Need the session IDs that currently hold sandbox containers. Self-hosted Claude Managed Agents, Compose stack. One-liner?**

Run this in your `docker compose` terminal:

```bash
docker ps --filter label=cma-server.sandbox --format '{{.Label "cma-server.session"}}'
```

The filter selects the sandbox containers, which are where sessions' tool calls run. Each one carries a `cma-server.session` label whose value is the ID of the session behind it, and the format string prints that value.

The output covers only sessions that have a container. A session still waiting for a worker has no container yet, so its ID won't appear. That suits the usual reason for running the command: when all 10 workers are taken, the list gives you the sessions to review, and you can archive the ones you don't use.